Connecting a Model Context Protocol (MCP) server to an enterprise identity system such as Okta or Entra works without workarounds under the protocol's July 28, 2026 spec. The reason is that authorization was aligned with how OAuth 2.0 and OIDC are deployed in production. Anthropic's announcement calls this change auth hardening, and it is part of MCP 2026-07-28.